**Q: Do I really have to describe every change to Claude in chat, like "fix the third paragraph under the second heading"? It's tedious.**

Asking Claude in chat is one way to edit an artifact, and there are two others.

If the artifact was made from a template, work in it directly: type in a doc, edit a slide, or move elements on a design canvas. It updates live as you go, whether you or Claude makes the change.

In a doc or Markdown document, highlight the text you want changed, click "Edit with Claude," and type your request. Claude applies the edit at the spot you marked, so you never have to explain which paragraph you mean.